Turning off `mcpPersistentAlwaysAllowEnabled`, the Claude Desktop on 3P (third-party) key that offers persistent "Always allow" approvals for MCP tools, changes several things at once. Saved approvals in the Claude tab stop applying. Read-only tools of known connectors ask for approval. Scheduled tasks reuse no approvals, unless `mcpScheduledTaskApprovalLifetimeDays` is 1 or more. Code is not fully covered: hooks there still apply, and so do user or project allow rules.